An on-call site reliability engineer hears that his company's developers will soon ship far more code with AI assistance. He worries that more changes will mean more things breaking, and asks whether any large company has reported on that.

Anthropic's Salesforce case study, originally published Oct 26 2026, addressed it. Salesforce had made Claude Code the primary AI agent across engineering, and the case study reported that quality rose alongside productivity: incidents fell 5% even as pull request volume climbed. Pull requests are proposed code changes, and the number merged per Salesforce developer rose 79% over the preceding year.

So in this one reported case, change volume went up while incidents went down. The engineer can bring both numbers to his planning meeting, noting that they are Anthropic's report of Salesforce's experience.